A folder of an MCP-served skill that is missing from the `resources/list` output is not necessarily unreachable. Under the Model Context Protocol Skills Extension (SEP-2640, Final, created 2026-04-23), listing is optional for folders, and they stay addressable either way. The address ends with the folder name and no `/` after it, as in `skill://pdf-processing` for a skill root. Both rules apply to what the proposal names directory resources, meaning resources whose `mimeType` is `inode/directory`.